The prompt is written, the tools are chosen, and the JSON files are in place, yet Omar cannot tell how to start his agent. He manages IT for a regional library system and built a small book-recommendation project in the `anthropics/agent-sdk-workshop` repository. He was about to try executing `config.py` directly.

The way to run it is the repo's `workshop` command. A breakout, meaning an agent folder under `02-breakouts/`, is started with `./workshop breakout <name>`, where the name matches the folder's name in `02-breakouts/`. Omar's folder is `02-breakouts/my-agent`, so he types:

```bash
./workshop breakout my-agent
```

The argument is the folder name alone, `my-agent`, without the `02-breakouts/` prefix. Had he copied the template to `02-breakouts/book-picks` instead, the matching command would be `./workshop breakout book-picks`.